**Q: Our key is in Azure Key Vault. Which fields does Anthropic's Terraform external key resource want, and do I need to register my own app?**

Your own app registration isn't needed by default. In the Anthropic Terraform provider's `anthropic_external_key` resource, `provider_config.azure` has four fields. `tenant_id` is the Azure AD tenant ID, and `key_name` is the name of the key within the vault. `vault_uri` is the Key Vault data-plane URI, in the form `https://{vault-name}.vault.azure.net` or `https://{hsm-name}.managedhsm.azure.net`. `client_id` is the Azure AD application (client) ID.

Omitting `client_id` uses Anthropic's multitenant app. Provide it only if you are using a single-tenant app registration in the customer's directory.